**Truncated or missing JSON from Claude through the OpenAI SDK**

Incomplete or absent JSON is possible when a `response_format` request goes through Anthropic's OpenAI SDK compatibility layer to the Claude API. The right first step is to throw the result away, raise `max_tokens` or `max_completion_tokens`, and try again. A second identical ending calls for no further retries. Compare the prompt with the schema to confirm that both request the same keys and values, since a schema mismatch can give the same signal on models later than Claude 5.5. The signal to watch for is `finish_reason: "length"`.